An ID that looks like `tdst_...` identifies a telemetry destination in the Claude API, which is an OTLP/HTTP endpoint that an organization exports spans to. To look that destination up, place the ID at the end of the path `/v1/organizations/telemetry_destinations/` in a GET request. Retrieve a Telemetry Destination calls this string path parameter `destination_id`, and it has no other path parameters.